"It will tidy my tables, and that is all," a senior program designer told colleagues who suggested she use AI on her plan for measuring results. She wanted evidence that staff elsewhere got more than formatting out of it.

Prosper Global's staff described something different. Nayid Orozco, who manages the humanitarian organization's Claude deployment, said in Anthropic's "Claude for Nonprofits" Q&A that the biggest surprise was how often people stopped describing Claude as a productivity tool and started calling it a thought partner. One person said it asks them the right questions to get to a better answer.

The closest parallel to the designer's task came from an advisor. Claude worked through a full indicator framework, the set of metrics used to measure outcomes, covering an impact statement, four outcomes, and fourteen outputs. The advisor described it as a genuine thought partner rather than just a formatter.